# Claude Code gateway sessions and the HIPAA configuration

An LLM gateway is a service on an organization's own infrastructure that receives Claude Code's requests and forwards them to a model provider. A Claude Code session routed this way isn't eligible for the HIPAA configuration. Eligibility depends on how a developer signs in and connects, and going through a gateway is not one of the eligible connection methods.

Administrators still have some control over these sessions. The managed settings file, which an organization pushes to developer machines through MDM, registry policy or configuration management, accepts keys that restrict features. Those keys have two limits. Setting them doesn't change a session's eligibility, and together they cover only part of what the HIPAA configuration changes.

Two examples show where the coverage ends:

- **Cloud sessions.** There is no managed key that turns them off.
- **Anthropic credentials in child processes.** The HIPAA configuration removes these credentials from the processes that Claude Code starts. No settings key does only that.

The variable `CLAUDE_CODE_DISABLE_NONESSENTIAL_TRAFFIC` can look like a shortcut for the same restrictions, but it shouldn't be used in place of the managed keys. It overlaps with them only partly, because it switches off some of the features and not all of them. WebFetch stays on when the variable is set. It also has a side effect that the administrator may not have intended, which is that Claude Code's auto-updater is turned off along with those features.